**Q: I'm the attorney who'll be reading these. How is the memo from the ip-legal plugin's clause review laid out, and what should it tell me?**

The `ip-clause-review` skill in anthropics/claude-for-legal sets a fixed order for its memo: the work-product header first, then the bottom line, the assignment gap check, clauses by severity, consistency flags, a jurisdiction note and approval routing.

Its stated goal is "a memo the lawyer can act on in one pass." For each IP clause, the memo is meant to say what the clause does, how it deviates from market or from your team's standard position, and what the risk is. Where appropriate, it also gives the specific redline to propose.